A wedding florist removes every stiff phrase from an email to a venue, yet it still feels machine-made, and she can't say why. The shape may be the cause. The Slop Test, a reference file of the outreach-composer skill in Anthropic's small-business plugin, gives Claude five structural tells to look for:

- Three neat parallel bullets, since real people write one thing or a messy list.
- A sentence that restates the previous one, since generated copy pads and owners do not.
- Every paragraph the same length, since "Real writing is lumpy."
- Em dashes everywhere, since owners use commas and periods.
- A closing that summarizes what was just said, which in a 90-word email is filler by definition.

Claude is told to run this test before the owner sees a draft.